After tidying some configuration files, a DevOps contractor hits two errors in a client's morning briefing agent, one when a run starts and one about the spending cap. Both are listed as common failures in the Daily brief quickstart (anthropics/claude-quickstarts), which runs on Claude Managed Agents.

The first, `mcp_egress_blocked_error` at the start of a run, means that `environment.yaml` lost a line. The agent reads GitHub through an MCP server, and he needs to restore this setting:

```yaml
allow_mcp_servers: true
```

The second, `400 invalid value for string field amount`, concerns the budget. The amount must be a quoted string, and it is counted in cents. The quickstart's budget of $5 per run is therefore written `"500"`, with the quotation marks.